Dana built a policy server that answers 403 when it dislikes a tool call from Claude Code. The commands run anyway, and they also ran the afternoon the server was down.

With an HTTP hook (`type: "http"`, which POSTs event data to an endpoint), an error status isn't the way to refuse. To block a tool call, the endpoint returns a 2xx status with the appropriate `hookSpecificOutput` fields in the JSON body.

On any other status, or when the request fails, Claude Code reports a non-blocking error and lets the action continue, unless the hook is one whose failure blocks the action. That accounts for both the 403 and the outage.

Dana should change her server to express denials in a 2xx body. To make a failed endpoint block the action as well, she sets `onFailure: "block"` on the hook.